A cookbook app builds a full month of meal plans in one go, and its loop sends a follow-up request whenever Claude stops partway. The developer worries that one unusually long plan could keep the loop going and run up the bill.

The app is using Resumable Messages, a beta feature (header `resumption-2026-10-08`) in which a paused turn is continued by a resuming request. Every served request is billed, so the ceiling for the turn has to live in the app. Code that resumes every pause should add up the `usage` from each request in the turn, compare the total with a limit the developer picked, and stop resuming once the total gets there.

The control is different when the SDK resumes automatically. In that case, set the SDK's limit on resuming requests.